# Planning a fetch allowance for a vendor-comparison agent

Consider an agent on the Claude Messages API, running `claude-opus-5-6`, that receives messages like "Compare the pricing pages of these three hosting vendors." Users supply vendor names and no links. How should its web fetch tool be set up, and how many fetches should it be allowed?

The missing URLs come first. A pricing page that is named without an address can be fetched only if the web search tool is enabled too, since Claude has to locate the page before retrieving it. The same holds for a named article, README or documentation section.

Next is the allowance. Web fetch imposes no cap by default, so the developer sets one:

```json
{"type": "web_fetch_20250910", "name": "web_fetch", "max_uses": 10}
```

The 10 covers a turn, which is a larger unit than one API call. If the agent resumes after a `pause_turn` stop, or sends a request whose last message consists only of `tool_result` blocks from its own tools, it is still inside the same turn. Six direct fetches before such a request leave four after it. The carry-over excludes fetches that Claude ran from code execution through dynamic filtering, the feature of `web_fetch_20260209` and later that filters pages with code before they reach the context.

The arithmetic changes if the agent adopts Resumable Messages, which are in beta. A turn resumed with a resumption token has `max_uses` enforced on each request and not on the turn as a whole, so more than 10 fetches can occur.

`max_uses` is a Messages API field. The web fetch tool in the Claude Managed Agents toolset comes without it.